Unstructured context in Notion pages can become organized tickets in a separate project management system, Linear, when Claude reads the pages and updates the tickets. New designs can likewise be generated directly inside Canva. Anthropic's October 31, 2025 article on the Model Context Protocol gave both as examples of the protocol in action, the first through the Notion and Linear Connectors and the second through the Canva Connector.